An automated job that must keep calling the Claude API after the employee who set it up is removed should not run on that employee's personal key, which stops working in a workspace shortly after its user is removed from it. The key type that outlasts its creator's removal is the service account key. It has a condition of its own: once the service account is removed from a workspace, the key stops working in that workspace shortly afterward.